A `multiagent` block of type `multiagent_20261001` configures three things on a Claude Managed Agents (beta) agent, one per member:

- `workflows`: dynamic workflows, programs the agent writes to run many agents in phases. Enabled if omitted at creation.
- `subagents`: direct delegation and the roster of listed agents. Enabled if omitted at creation.
- `advisor`: a model the agent consults mid-turn. Disabled if omitted at creation.

On Amazon Bedrock, `multiagent` takes only the `coordinator` type and advisor models are not available.